Two conditions justify running agents in parallel: latency is the bottleneck, and the tasks are independent. One condition justifies adding an evaluator-optimizer loop for iterative refinement: the gain in quality is measurable. Otherwise the default is a sequential workflow that executes tasks in a fixed order. This rule of starting with the simplest pattern that solves the problem comes from Anthropic's March 2026 article "Common workflow patterns for AI agents—and when to use them".